**`quickdesign video concat`**

`quickdesign video concat` is the final step of the QuickDesign skill's voice-continuity workflow, which builds a multi-segment video with one consistent voice. The command joins the generated segments into a single video, and `ffmpeg -c copy` is listed as an alternative. Concatenation works here because every segment is a fresh output of Seedance 2.0 R2V (reference-to-video), so all of them share the same codec, resolution and audio parameters.